A party that has just been sent a cease-and-desist letter needs an assessment of the letter, a view of its exposure and a set of options. Claude is instructed to produce these and write them up as a triage memo once the user supplies the letter by path or by pasting its text, with routing to matter creation where warranted. The workflow is the `--receive` mode of the `cease-desist` skill in Anthropic's IP Counsel plugin, `ip-legal`, in `anthropics/claude-for-legal`.

```
/ip-legal:cease-desist --receive ~/Downloads/incoming-cd-acme.pdf
```